A team with a half-finished conversation that would fail the Claude Opus 5.6 prefix check, the test that content before a thinking block is unchanged, has two options to weigh. Staying on the current model until the conversation ends means holding back the migration changes for it. Moving ahead anyway means the request goes through without the reasoning held in the failing blocks, and possibly with more output tokens. That second, stopgap route is `"prefix_mismatch_behavior": "drop_block"`, set in `block_binding` under `thinking` and sent with the `thinking-binding-controls-2026-08-01` beta header.